**Why MCP event streams avoid `: keepalive` comments**

An SSE comment such as `: keepalive` has no way to hold a position marker, so the Model Context Protocol Events extension proposal (SEP-3415, created 2026-10-05) does not use it on Streamable HTTP push streams. Keepalives there are `data:` frames that report how far the server has checked upstream. That moves the client's saved position forward during stretches with no matching events. For an event type that does not support replay, the reported value is `null`. The value travels in the `cursor` param of `notifications/events/heartbeat`.